`Option+K` on Mac, or `Alt+K` on Windows and Linux, inserts a reference to specific lines into a prompt in the Claude Code VS Code extension. Select the lines in the editor first, then press the shortcut. The inserted reference contains the file name and the line range, as in this example:

```
@app.ts#5-10
```